An online tutoring company has a Python service for grading and a TypeScript service for lesson drafting. Both use Claude Managed Agents with a self-hosted environment, where tools run in the company's own containers. Each team was about to hand-write a loop that asks Anthropic's queue for jobs.

Both SDKs already ship that loop as the mid-level work poller, which yields claimed work items for an orchestrator to dispatch. Python exposes it as a method that takes `environment_id`, `environment_key`, `drain`, `block_ms`, `reclaim_older_than_ms` and `auto_stop`:

```python
async for work in client.beta.environments.work.poller(
    environment_id=environment_id,
    environment_key=environment_key,
    drain=True,
    block_ms=None,
    reclaim_older_than_ms=2000,
    auto_stop=False,
):
    ...  # start a container for this item
```

Here `client` is an `anthropic.AsyncAnthropic` instance. TypeScript offers a `WorkPoller` class with camelCase options, imported from the beta helpers path:

```typescript
import { WorkPoller } from "@anthropic-ai/sdk/helpers/beta/environments";

const poller = new WorkPoller({ client, environmentId, environmentKey, autoStop: false });
```